**Q: How does the text of a Claude Code slash-command skill refer to whatever the user typed after the command?**

It uses the `$ARGUMENTS` placeholder. In the Claude Code example-plugin, found in Anthropic's anthropics/claude-plugins-official repository, the body of `skills/example-command/SKILL.md` has a heading for arguments followed by a single line:

```markdown
## Arguments

The user invoked this with: $ARGUMENTS
```

Here `$ARGUMENTS` stands for the arguments the user invoked the skill with, such as `my-argument` in `/example-command my-argument`. The placeholder appears in the Markdown body of the file, below the YAML frontmatter, and the skill's instructions begin by telling Claude to parse the arguments the user provided.